**I write Carbone templates regularly. Does the Carbone Skill for Claude get into the finer details, like how loops are declared or where formulas go in a spreadsheet?**

Its listing in the Claude plugin marketplace says it does. Both of your examples are named there, as two-row loop declarations and spreadsheet formula placement. The listing adds formatter chaining and conditional show/hide blocks to the same group of things that are understood with the skill installed. It also mentions enterprise features of Carbone, giving aggregation functions as the example. These five items are the listing's own description of how far the official Carbone templating reference goes into the language.